A finance analyst, Oumar, opens a new report and sees that a colleague apparently has a daily cap of 50,000 dollars and has spent over 12,000. The developer's integer parser also crashed on one value.

The numbers come from List Effective Spend Limits (`GET /v1/organizations/spend_limits/effective`), a beta Claude API endpoint for Claude Enterprise organizations only. Money values are JSON strings in the minor unit of `currency`, which is cents for USD:

```json
{
  "amount": "50000",
  "currency": "USD",
  "period": "daily",
  "period_to_date_spend": "12050.5"
}
```

That is a daily limit of $500.00 and spend of $120.505. `amount` is an integer string, or `null` when no limit applies for that period. `period_to_date_spend` may carry up to three decimal places because metered usage is not rounded to whole cents, so it needs a decimal parser. It reads `"0"` when the spend reading is temporarily unavailable.